A fitness company already routes all of its iOS app's traffic through its own servers, which check who is calling. Hana, the mobile lead, wants Claude requests to take the same path, with the Anthropic credential kept on the server.

Claude for Foundation Models, the beta Swift package for using Claude through Apple's Foundation Models framework on the OS 27 betas, supports this with `.proxied` authentication:

```swift
ClaudeLanguageModel(
  name: .sonnet5,
  auth: .proxied(headers: ["X-App-Token": "..."]),
  baseURL: URL(string: "https://api.yourapp.com/claude")!
)
```

Requests go to the relay at `baseURL`, meaning the company's own backend, which adds the credential server-side. The app therefore ships no key. Whatever Hana puts in `headers` is sent on every request, so the proxy can authorize the caller. If her relay needs no such headers, she passes an empty dictionary, `[:]`.